`sha-exempt` is an input of the `bump-plugin-shas` action in the anthropics/claude-plugins-community repository, and it is empty by default. It lists the names of plugins that are deliberately left unpinned, meaning their marketplace entries carry no commit SHA. The action skips those names. Without the listing, the nightly run would re-pin them. The `validate-plugins` action uses the same list.